**Bringing local files and tool code to a managed agent**

An agent that used to read files from your disk and call your functions needs both connections rebuilt on Claude Managed Agents (beta). Your functions stay in your process, invoked from the event loop whenever the session emits `agent.custom_tool_use`. The files take a two-step route, first an upload through the Files API and then a mount on the session under `resources`. Hold production traffic back until a test session has exercised the migrated flow.